**Gone from the Word add-in, still in the list**

After a Claude Enterprise user deletes a conversation in Claude for Microsoft 365 in Word, the Compliance API's local session list (sessions on users' machines) keeps showing it, and only retention ends that. The same holds for the other Microsoft 365 apps and for the Claude add-ins for Google Docs, Sheets and Slides, since the deletion happens on the client alone. Code that looks for a deletion timestamp or a lifecycle state on the object finds nothing, because local sessions carry no `deleted_at` and no `status`.